For orchestration patterns, the Zoom Plugin's rest-api skill in Anthropic's knowledge-work-plugins repository offers an `examples/` directory, with the warning that path names should not be taken from it as canonical. Discovering which Zoom SCIM2 API endpoints exist, and keeping an inventory of them, is a different job. The plugin assigns it to the reference file `partner-built/zoom-plugin/skills/rest-api/references/scim2.md`.